# Multiple-choice practice: structured outputs on Claude Fable 5

Each problem assumes a Claude API request to `claude-fable-5` that includes a JSON schema. Claude Fable 5 is one of the Claude 5.5 and earlier models.

**1. Which server-side fallback configuration can send the request to a model later than Claude 5.5?**
(a) `fallbacks: "default"` (b) a `fallbacks` entry that names the later model (c) either one

Answer: (b). The default setting keeps a request with a schema on the earlier models.

**2. The request also uses thinking. How does the schema affect the thinking section?**
(a) The thinking must be valid against the schema (b) the two features conflict (c) the schema doesn't constrain it

Answer: (c). The API compiles the schema into a grammar, and grammar state resets between sections, which leaves Claude Fable 5's thinking free of the schema.

**3. The app uses web search. Does the note on citations with web search in Anthropic's Structured outputs guide apply?**
(a) Yes, to all models (b) only to Claude Mythos Preview (c) no, only to models later than Claude 5.5

Answer: (c). Claude Mythos Preview and models numbered 5.5 or lower are outside that note.

**4. A tool has `strict: true`. What do you take from "When a call doesn't match" in Strict tool use and from the troubleshooting entry "A strict tool call is missing or cut off"?**
(a) Everything (b) nothing (c) two items

Answer: (c). Both cover later models, with two exceptions that hold for Claude Fable 5: the warning about when to run tool calls, and the advice to run tools only at `tool_use`.